A chemist running Raman and NMR work wonders whether a common data format covers her instruments or only the biology ones used down the hall.

The Allotrope Simple Model (ASM) is a JSON-based standard for laboratory instrument data with a separate schema for each technique. The schema overview in the instrument-data-to-allotrope skill, part of Anthropic's bio-research plugin, says the official ASM repository includes 65 technique schemas. Both of her methods appear as `raman` and `nmr`. Others on the list include absorbance, cell-counting, flow-cytometry, gc-ms, lc-ms, liquid-chromatography, mass-spectrometry, pcr, plate-reader, spectrophotometry and x-ray-powder-diffraction. The schemas are hosted at https://gitlab.com/allotrope-public/asm/-/tree/main/json-schemas/adm, where she can look up the technique she needs.